Staking, validators and governance on Cosmos networks such as Osmosis, Pocket and Akash each have a tool named for them in one plugin for Claude: `cosmos_get_staking`, `cosmos_get_validators` and `cosmos_get_governance`. Three further Cosmos tools, `cosmos_get_balance`, `cosmos_get_transaction` and `cosmos_get_block`, bring the listed total to six. The plugin is BlockchainQuery, found in the Claude marketplace and provided free by the Pocket Network Foundation.